Finding the files that belong to a particular Claude Managed Agents session (beta) takes two request fields in C#: the session ID as the scope, and an explicit beta value, `managed-agents-2026-04-01`, which the scope field requires. They are passed as `ScopeID` and `Betas` to the `List` method of `client.Beta.Files`:

```csharp
var files = await client.Beta.Files.List(new()
{
    ScopeID = session.ID,
    Betas = ["managed-agents-2026-04-01"],
});
```

An `await foreach (var file in files.Paginate())` loop then visits each file in turn.